On a correct Cash Flow Statement, each period opens with the prior period's ending cash and closes at the Balance Sheet cash figure. In between, the Net Income that starts operating cash flow (CFO) agrees with the Income Statement, add-backs like depreciation and amortization (D&A) and stock-based compensation (SBC) agree with their sources, and a rise in a working capital asset appears as a negative because it uses cash. CapEx reconciles to the PP&E schedule or fixed asset roll-forward, and financing flows reconcile to changes in Balance Sheet debt and equity accounts. Anthropic's 3-statement-model skill lists these checks for Claude in Step 4.